Advisors ask questions such as "if rates rise, how does that affect my portfolio?" and "is my equity too high?", which call for volatility and stress-test reads rather than a drift table alone. Those reads show the risk in a household's allocation and its behavior under stress, and they are meant as additive colour on the portfolio platform's Step 1 figures, never a replacement. They come from Step 2b (Portfolio Analytics) of the portfolio-rebalance-review skill in Anthropic's Claude for Financial Advisors plugin.